**Two causes behind `account workload drained`**

`[runner:exit] account workload drained — exiting` means a Claude Code self-hosted runner, the process that executes sessions on your host, has no session left to run. Two example situations lead to it, and they need different handling. If you archived or deleted the session, simply start the runner again. If the session failed to start, fix whatever caused the failure first and only then start the runner again. Both apply to self-hosted environments, which Team and Enterprise plans have in public beta.